**Q: With Claude Managed Agents, where do I define the agent itself versus the sandbox it runs in? I'd like the agent definition to be versioned and shared across runs.**

Those are two different Claude API endpoints, and both are in beta.

The agent definition goes through the Agents API (`POST /v1/agents`, `GET /v1/agents`). It defines agent configurations for Claude Managed Agents that are reusable and versioned, which covers your requirement.

The sandbox side goes through the Environments API (`POST /v1/environments`, `GET /v1/environments`). It configures sandbox templates for agent sessions.

Actually running a session is the job of a third beta API, the Sessions API, at `POST /v1/sessions`.